# Decision guide: what an MCP tool should return

A tool on a Model Context Protocol (MCP) server runs when a client sends a `tools/call` request. In protocol version `2026-07-28`, the result carries a `content` array of content objects, so one response can hold output in more than one format. Every content object declares its kind in a `type` field.

| What the tool has to return | `type` value |
| --- | --- |
| Text content | `text` |
| An image | `image` |
| Audio | `audio` |
| A resource link | `resource_link` |
| An embedded resource | `resource` |

**When the output is a sentence or a report,** a `text` object fits. A weather tool, for instance, can return this result:

```json
{
  "resultType": "complete",
  "content": [
    {
      "type": "text",
      "text": "Current weather in San Francisco: 68°F, partly cloudy with light winds from the west at 8 mph. Humidity: 65%"
    }
  ],
  "_meta": {
    "io.modelcontextprotocol/serverInfo": {
      "name": "example-server",
      "version": "1.0.0"
    }
  }
}
```

**When the output involves a resource,** note how close the two type names are. A link to a resource uses `resource_link`, and a resource embedded in the result uses `resource`.

**When the output is a JSON value,** the tool can also return structured content. It goes in the `structuredContent` field of the result. The field is optional, and the weather result above returns only text.

**A caution about model support:** Not every language model accepts all five content types. A client may therefore receive content that its model does not support, and it may need to handle that content itself.